Claude Code merges `allowedMcpServers` entries from every settings scope, which lets users broaden an organization's list of permitted MCP servers in their own settings. An administrator who wants allowlists outside managed settings ignored turns on `allowManagedMcpServersOnly` in the managed settings file, alongside the list itself:

```json
{
  "allowManagedMcpServersOnly": true,
  "allowedMcpServers": [
    { "serverUrl": "https://api.githubcopilot.com/*" },
    { "serverUrl": "https://*.internal.example.com/*" }
  ]
}
```

Blocking remains open to users, since `deniedMcpServers` entries in user settings keep working. Outside managed settings sources, the lock has no effect.